**Approved Users limit (Red Team Access and Specialized Access)**

The Approved Users requirement caps membership of the Granted Workspace, the workspace that a Cyber Verification Program grant from Anthropic covers. At both Red Team Access and Specialized Access, the cap is 25 Approved Users, and each must personally perform or directly supervise the work for which the grant was approved. Workload identities are not counted against the 25. A customer that needs more seats may request them in writing, and an email is sufficient.